Image count and request size are two separate ceilings on a Claude API request. The count allows 600 images, or 100 on models with a 200k-token context window. The size limit is 128 MB on the first-party Claude API, other platforms set their own, and it can be reached before the count is. Uploading images with the Files API and referencing each by `file_id` keeps the payload small. Even then, a request with many large images can fail short of 600, so reduce dimensions or file sizes before uploading.